**Is Claude's SumUp plugin just a pile of static docs, or can it reach the live API?**

It has both. The SumUp plugin for Claude connects to SumUp's MCP server, and that connection is what gives it live API access. Alongside the connection, the plugin bundles detailed reference documentation for 18 integration types. Those 18 include server SDKs in several languages, terminal solutions such as the Android Reader SDK and Cloud API, and online options such as the Checkout Widget and the Checkouts API. So a developer building a SumUp integration with Claude gets the packaged reference material as well as a link to SumUp's API through the MCP server.